A release manager at a software agency is puzzled. His developers now produce code far faster with AI help, yet releases are not arriving much sooner, and he wants to know where the delay went.

Fiona Fung, Director of Engineering for Claude Code and Claude Cowork, addressed this pattern at Code w/ Claude SF 2026. She argued that for years engineering bandwidth was the expensive part of building applications, and that planning and shipping processes, first waterfall and then agile, were built around that cost. On the Claude Code team, she said, writing code, writing tests and refactoring rarely slowed work anymore. The bottlenecks did not go away, though: verification, code review and security took their place. By Fung's account, the release manager's open questions are now whether the code is correct, how it is maintained, and how humans keep up with reviewing it.